**I've taught for fifteen years and my lessons are already written. Am I right that Anthropic's K-12 teacher skills include one just for getting ready to teach a lesson I already have?**

Yes. That skill is `k12-lesson-prep`, part of the anthropics/k12-teacher-skills repository and included with Claude for Teachers. It acts as a prep partner for a lesson that the teacher already has. The skill works through the lesson's key student task together with you, and at the end it leaves a short prep note. That note is teacher-only, meaning it is written for you and not for your students. For tiered versions of the same lesson, the skill to use is `k12-lesson-differentiation`.